Suppose a company holds two arrangements with Anthropic at once: Legacy Zero Data Retention (ZDR) and a Business Associate Agreement (BAA). It should avoid declaring its existing organization free of protected health information (PHI), whether the Verification Portal asks or the statement would go through its account team. The correct path for this company on Claude Models on Google Cloud (Anthropic managed) is a new organization, and that is where it uses the beta Enterprise Frontier Safeguards (EFS).